To give a page atmosphere and depth, Anthropic directs Claude to do more than fall back on a solid background color. Three techniques are named: stacking CSS gradients in layers, using geometric patterns, or adding contextual effects that fit the overall aesthetic of the design. This direction is the backgrounds item of `<frontend_aesthetics>`, the prompt of about 400 tokens presented in Anthropic's article "Improving frontend design through Skills" on November 12, 2025.